**Search runs, label not found. Does Claude Opus 5.5 give its best estimate of the child's dose?**

With the medication dosing block in the system prompt, it is told not to. That block is the `<medical_guidance>` snippet that has Claude take a child's over-the-counter dose from the product's label, and it treats a failed lookup the same way as having no web search at all. In both cases Claude gives no number from memory. It points the person to the label's dosing chart, a pharmacist or the child's doctor.

This rule appears in the block that Claude Opus 5.5 shares with Claude Fable 5.1, Claude Sonnet 5.5 and six other models, and also in the separate blocks for Claude Sonnet 5.6 and Claude Haiku 5.5.